Keeping the prompt cache intact while adding a system instruction late in a session is the purpose of mid-conversation system messages, which are `role: "system"` entries placed in the Messages API `messages` array. Picking a supported model such as Claude Opus 5.5 is not sufficient on Amazon Bedrock (bedrock-runtime), because the way the request is sent also counts. Requests made with Converse do not get the feature. The developer has to send them through InvokeModel.